**`claude mcp add-json`**

`claude mcp add-json <name> '<json>'` is the Claude Code command that adds a Model Context Protocol (MCP) server directly from a JSON configuration. The JSON must conform to the MCP server configuration schema and has to be properly escaped in your shell. This example adds an HTTP server with an `Authorization` header, then verifies it with `claude mcp get`:

```bash
claude mcp add-json weather-api '{"type":"http","url":"https://api.weather.com/mcp","headers":{"Authorization":"Bearer token"}}'
claude mcp get weather-api
```